Assured Workloads is the Google Cloud offering through which federal agency employees and contractors access Claude models on Vertex AI. It provides enhanced security and compliance controls designed for government workloads. Anthropic named it as the access route in its April 2, 2025 announcement that Claude was authorized for FedRAMP High and DoD Impact Level 2 (IL2) workloads.